**Q: Doesn't picking a smaller Claude model mean giving up context length? I assumed Haiku would have far less room than Opus.**

That assumption doesn't hold for the latest Claude models. Claude Haiku 5.5 has the same 1M-token context window as Claude Opus 5.6, Claude Sonnet 5.6 and Claude Fable 5.2. All four also share a max output of 128K tokens, which is the limit on the synchronous Messages API.

You may be thinking of an older model such as Claude Haiku 4.5, whose window is 200K tokens. Older models might still be available to call, but where possible you should default to those four latest models. Context window and max output won't separate them, so compare them on price, latency and the kind of workload instead.